A team ships a TypeScript app on Claude Managed Agents (beta) in which one custom tool runs a test suite for up to ten minutes and another waits for a person's sign-off. Real users rely on the app. Each tool meets one of the two conditions for leaving the basic streaming loop behind: running longer than 325 seconds, or possibly needing approval. Either condition alone is enough. The pattern to build on is the reference custom tool loop (`@anthropic-ai/sdk` 1.19.0 or later), which survives reconnects and restarts and retries failed sends.